**Q: I'm just getting started, and I sometimes want Claude to look things up on the web. Does the claude-code-setup plugin name any tool for that?**

Exa MCP is the one it names. The plugin's claude-automation-recommender skill has a reference on MCP (Model Context Protocol) servers, which extend Claude by connecting it to external tools and services, and it files Exa MCP under the AI & ML heading as best for web search and research. Three cases call for recommending it. Research tasks are the first, where the aim is to find current information. Competitive analysis is the second, with market research as the example. Documentation gaps are the third, where a search helps in finding examples.